Before adding a file-sharing site to the hosts that Claude's code may contact, an administrator at an architecture studio asks a question: will the designer see a prompt before anything gets sent there?

By default, no. In Chat in Claude Desktop on third-party (3P), commands in the advanced file analysis sandbox, the isolated local VM where Claude runs code on attachments, run without an approval prompt. Once a host is in `allowedEgressHosts`, a command can upload to it anything the sandbox can read, such as the conversation's attached files. A command can also download something from that host and run it.

To get a prompt before each command, the administrator sets `"Bash"` to `"ask"` in `builtinToolPolicy`, a policy that covers tasks and Code sessions as well. Sandbox network access exists in Claude Desktop 2.42304.0 or later.